**Q: We're moving our fleet to Claude Desktop v5.11492.0. What new admin settings came with it?**

Claude Desktop v5.11492.0 (2026-11-12) listed five new managed configuration keys, by MDM name for plist or registry deployment:

- `remoteFileDownloads` (beta, enum): SSH and WSL file downloads. Versions 5.1231.0 and later already read it.
- `autoModeClassifierModel` (string): the Auto mode classifier model.
- `builtinBrowserClientCertificateHosts` (string array): sites allowed a client certificate in the built-in browser and preview panes. It was read from machine-wide device management only.
- `enforceConsoleSignInOrgList` (boolean): enforces Required organization for Claude Console sign-in. It was read from a device profile only.
- `deploymentLogo` (string): the deployment logo.

The equivalent JSON shape was:

```json
{
  "codeSurface": {
    "remoteFileDownloads": "<all|limited|none>"
  },
  "workspace": {
    "autoModeClassifierModel": "<string>"
  },
  "builtinBrowser": {
    "clientCertificateHosts": ["<string>"]
  },
  "authentication": {
    "enforceConsoleSignInOrgList": "<boolean>"
  },
  "appearance": {
    "deploymentLogo": "<string>"
  }
}
```